A developer wants an internal Model Context Protocol (MCP) server available both to an agent in Claude Managed Agents and to colleagues using claude.ai. That takes two tunnels. The agent, like any Messages API call, goes through an MCP tunnel on Claude Platform, the research-preview feature that connects a workspace to private servers. The claude.ai users need a separate tunnel with different documentation to follow, because its network requirements and security model are its own. That second one is the MCP tunnel in Claude Enterprise.